The `/ip-legal:clearance` skill, from Anthropic's claude-for-legal repository, explains how two trademark confusion factors are to be read. Similarity of goods or services does not ask whether the goods are identical; it asks whether consumers would expect them to come from the same source. Strength of the prior mark is rated as fanciful, arbitrary, suggestive, descriptive or generic, together with fame evidence if there is any. According to the skill, a strong prior mark gets wider protection.